A data engineer runs a storage migration in which certain properties must not change. "Success criteria" feels too loose for her; she needs statements that can be proven false.

The project-artifact skill in anthropics/claude-plugins-official, which builds project status pages from Claude Code, offers an optional step for a heavyweight project such as a migration with strict invariants. The page may rename "Success criteria" to "Requirements", split must-haves from nice-to-haves and give each one a falsifiable check. The skill describes two kinds. A static check looks like "this diff is empty". A dynamic check looks like "run X with the flag on, observe Y stays flat".

None of this is mandatory, and the skill says to skip what a project does not need.